# Troubleshooting: A Claude Compliance API Activity Seems to Be Missing Details

**Symptom.** An activity returned by `GET /v1/compliance/activities` shows that something happened but not the values involved. For the types below, this matches the defined shape of the record.

**The Office agents export headers are not shown.** The `org_office_agents_otlp_settings_updated` activity records updates to the organization's Office agents OpenTelemetry monitoring export settings. Header values are never included. The optional `otlp_headers_change` field only reports `"set"`, `"cleared"` or `"unspecified"`, and it is null when the update neither set nor cleared the headers.

**`otlp_headers_change` says `"set"`, yet nobody altered the headers.** Any non-empty submission is recorded as `"set"`, even a resubmission of an unchanged value. The field therefore does not prove that the headers differ from before.

**The earlier export protocol is needed.** Look at `previous_otlp_protocol` on that same activity, next to `new_otlp_protocol`. Each is an optional string that can be null, so either may be unavailable on a given record.

**The SSO group role mappings are absent.** An `org_sso_group_role_mappings_updated` activity reports that the organization's single sign-on (SSO) group role mappings were updated. It contains just `type`, `actor`, `id`, `created_at`, `organization_id` and `organization_uuid`, with no old or new mappings. The similarly named `org_sso_seat_tier_mappings_updated` is a different type, and that one has optional `previous_mappings` and `current_mappings` fields.

**A parent search shows no search details.** `org_parent_search_performed` records that an organization parent search was performed. It has the same six common fields and nothing further.